**Q: Quickest prompt fixes for better research answers from Claude?**

Two changes come first with Claude's latest models, which are effective at finding information in several sources and synthesizing it. Spell out success criteria, meaning a description of what a successful answer to your question looks like. Then ask Claude to check what it finds against more than one source. For example:

```text
Compare these three open-source charting libraries. A successful answer states each library's license and supported chart types. Verify each claim across multiple sources.
```

In this prompt, the second sentence defines the target, and the third requests the cross-checking.